An administrator at a publishing house has been asking editors by email when they last worked with Claude on their own desktops, then typing the answers into a sheet. The replies are vague and come in several time zones.

The Claude Compliance API's List local sessions endpoint, `GET /v1/compliance/apps/sessions/local`, reports the product and the times directly. Its example response shows a Cowork session, excerpted here:

```json
{
  "product_surface": "cowork",
  "created_at": "2026-07-09T14:02:11Z",
  "updated_at": "2026-07-09T15:47:33Z"
}
```

The `product_surface` value `cowork` means Cowork in Claude Desktop on the user's machine. Both timestamps are RFC 3339 in UTC. `created_at` marks the session's first retained inference call and `updated_at` marks its last. On the list endpoint, `updated_at` is a lower bound, so for a session that is still active it can momentarily lag the true last activity.